**Entering a name instead of the token**

Kwame administers IT for an architecture practice. The token for the practice's project-tracking API is already set up as an entry with an id in the secrets file of their self-hosted Agent Proxy, the component that adds credentials to Claude Tag requests from a self-hosted environment. Now the custom connector form asks for a header value, and he wants to use that entry instead of pasting the token.

A secret reference does this:

1. Make sure the **Use secret references from your self-hosted agent proxy** checkbox is selected. It shows to someone with permission to manage the whole organization, once a self-hosted environment has an Agent Proxy key that isn't revoked or expired.
2. Enter the entry's id in place of the secret's value. For a header value, that is the **Secret reference** column.

Anthropic stores the reference in place of that value, and the proxy reads the secret itself.